**I repointed the parent at the upgraded agent. Why is my schedule unchanged?**

*Setup: a `writer` agent is listed by an `editor` agent, and a scheduled deployment runs `editor`. I upgraded `writer`'s model, then fixed `editor`'s list. Scheduled runs still use the old `writer`.*

One step is missing. In Claude Managed Agents (beta), making `editor`'s list reference the new `writer` version is an update to `editor`, so `editor` got a new version as well. Your scheduled deployment still holds the old `editor` version, whose list references the old `writer`.

Move the deployment to the new `editor` version. Then check everything else that holds an `editor` version: pins used at session creation and any agent that lists `editor`. If you update such an agent, it gets a new version too, and the same checks apply to it.